**Q: So after the quote function returns 100, is a bare `100` what Claude gets back? Curious how Anthropic's customer support agent guide handles it.**

A: Claude gets a readable phrase with the currency symbol and the period included. The guide's Python method `handle_tool_use` formats the premium before it becomes the content of the `tool_result` block, which carries a tool's output back to Claude:

```python
def handle_tool_use(self, func_name, func_params):
    if func_name == "get_quote":
        premium = get_quote(**func_params)
        return f"Quote generated: ${premium:.2f} per month"

    raise Exception("An unexpected tool was used")
```

With the stub's fixed value of 100, the string reads `Quote generated: $100.00 per month`, because `:.2f` prints two decimal places. The method recognizes only `get_quote`. Any other value of `func_name` falls through to the last line and raises `Exception("An unexpected tool was used")`.